The job crashed because the machine ran out of memory. A research engineer at a biotech startup had been trying to place a very big collection of newly sequenced cells onto a pre-trained atlas model in a single run, and he needs a way forward.

His method is scArches, short for single-cell architecture surgery, which maps new data to a pre-trained reference model without retraining from scratch. The new data is called the query. The scvi-tools skill in Anthropic's bio-research plugin includes a scArches reference with a troubleshooting table, and its entry for a memory error names a large query as the cause. The recommended solution is to process the query in batches. For the engineer, that means handling his cells in smaller portions instead of passing the whole dataset through the mapping at once.